**So chat, recording, whiteboard and the rest in the Zoom Video SDK for Web are separate objects that I fetch from the main client?**

That's correct. `VideoClient` exposes each feature client through a getter, and the Zoom plugin for Claude's API reference lists them:

```typescript
client.getChatClient();                 // ChatClient
client.getCommandClient();              // CommandChannel
client.getRecordingClient();            // RecordingClient
client.getLiveTranscriptionClient();    // LiveTranscriptionClient
client.getLiveStreamClient();           // LiveStreamClient
client.getSubsessionClient();           // SubsessionClient
client.getWhiteboardClient();           // WhiteboardClient
client.getBroadcastStreamingClient();   // BroadcastStreamingClient
client.getRealTimeMediaStreamsClient(); // RealTimeMediaStreamsClient
client.getLoggerClient();               // LoggerClient
```

Three details stand out. `getCommandClient()` returns a `CommandChannel`, so its type name does not mirror the getter the way the others do. `getRealTimeMediaStreamsClient()` gives you the RTMS client. The logger getter, `getLoggerClient(options?)`, is the one that accepts an optional `options` argument.